**I'm new to administering Claude Enterprise. Where do I click to choose the effort level that a custom role's new conversations start at?**

That setting is the role's default effort level, and it's in the role editor next to the role's default model:

1. Click the role you want to edit, or create a new role.
2. Open the Models tab and select a model under Default model.
3. Still under Default model, choose an option in the effort level dropdown list: "Use Anthropic's recommended default effort" or a specific level.
4. Click "Save changes."

The level you choose applies to new conversations on the role's default model, and it can't exceed the organization's effort cap for that model. Some models don't support effort level settings at all.